**One sentence that tells Claude what a tool is for**

"Create a calendar event with attendees and optional recurrence." That sentence is what Anthropic's tutorial gives Claude to explain its `create_calendar_event` tool. When a user asks `claude-opus-5-6` to schedule a 30-minute sync in that example, the model considers the request together with the sentence, and the expected outcome is a call to the tool. A developer writing a tool for the Claude API supplies such text because the decision to call depends on it. The sentence goes in the tool definition's `description` field.